**I've clicked through every tab of my Okta app hunting for the audience and scope settings that Claude API federation needs. Am I looking in the wrong place?**

Yes, those are set on a different Okta object. Workload Identity Federation, which exchanges an Okta JWT for a short-lived Claude API token, involves two of them.

The service app integration (type **API Services**, OIDC, machine-to-machine) holds the generated Client ID and the client authentication method.

The custom authorization server is where you configure the audience (`https://api.anthropic.com`), the scope, the access policy and any custom claims that you want to match on. You can configure your default authorization server for this or create a new custom one.